Council staff using a small town's policy-briefing tool keep copying Claude's chat answers into a word processor. They have asked the developer for a short report that arrives as a Word file they can edit.

Claude Platform offers the Word Agent Skill for this, an Anthropic-managed Skill that creates and edits documents. Its identifier is `docx`. List it in `container.skills` of a Messages API request and add the code execution tool, since Skills cannot run without it. In the Python SDK:

```python
response = client.messages.create(
    model="claude-opus-5-6",
    max_tokens=16000,
    container={
        "skills": [{"type": "anthropic", "skill_id": "docx", "version": "latest"}]
    },
    messages=[
        {
            "role": "user",
            "content": "Write a 2-page report on the benefits of renewable energy",
        }
    ],
    tools=[{"type": "code_execution_20260521", "name": "code_execution"}],
)
```

Choose a model that supports the code execution tool. To deliver the report, extract its file ID from the response and fetch it through the Files API.